**Wiping Claude Code settings and cached data in PowerShell**

A Windows user who wants Claude Code's settings and cached data gone should expect to lose session history, MCP server configurations, allowed tools, and all settings. From the project directory, two PowerShell commands clear project-specific settings:

```powershell
Remove-Item -Path ".claude" -Recurse -Force
Remove-Item -Path ".mcp.json" -Force
```

Two more clear user settings and state:

```powershell
Remove-Item -Path "$env:USERPROFILE\.claude" -Recurse -Force
Remove-Item -Path "$env:USERPROFILE\.claude.json" -Force
```

Together they remove the Claude Code configuration files on Windows.